Hugo, a game developer, defined a variable in his Windows user profile that tells his build script where the art assets are. The script works in his terminal, yet inside the sandbox the variable is missing.

He is using the experimental MXC backend of the Anthropic Sandbox Runtime (srt), selected with `windows.backend: 'mxc'`, and this is one of its known limitations. The child's environment is sealed, where the child is the process started for a sandboxed command. It receives three things: a fixed set of Windows variables, the proxy settings, and srt's own variables. It never receives the user's profile environment.

Editing or re-adding the variable in his profile will therefore change nothing for sandboxed commands. Hugo needs a build script that does not depend on profile variables when it runs under this backend.